Seven Opus model IDs can be named in a Claude Platform request that sends a JSON schema and expects the response to follow it. Four are 4.x versions: `claude-opus-4-8`, `claude-opus-4-7`, `claude-opus-4-6` and the dated `claude-opus-4-5-20251101`. Three are 5.x versions: `claude-opus-5-6`, `claude-opus-5-5` and `claude-opus-5`. The capability they share, useful for turning text such as an invoice into code-readable fields, is structured outputs.